**Claude Mods (Claude Code)**

Claude Mods is a Claude Code capability that arrived in version 2.1.287 on October 1, 2026. It widened what a plugin may do: from that release, plugins could modify deeper behavior in Claude Code. The same version shipped a built-in mod named "You should know", in which a side agent flags things that the user or Claude might miss. Running `claude --version` shows whether an installation is at 2.1.287 or later.